**Can I bucket `review` and `review_due` together in my Compliance API Security posture report? The names look like two stages of one thing.**

Keep them apart, because the two values are not related and live in different fields.

`review` is a value of a control's `status`. It applies to automatic controls, means the current value is looser than the recommended value, and carries the rating `failed`.

`review_due` is a value of `state` inside the control's `attestation` object. It means the attestation's end date has come, so the attestation is no longer in effect.

One describes a setting and the other describes an attestation's timing. A manual control, for example, can have status `not_attested` with an attestation in state `review_due`.